Before a planned connection between two accounts, an IT coordinator at an HVAC dispatch software company wants to "tidy up" the staff account: sign in to the verification site from it, click through any agreements, and ask Anthropic to stop retaining its data.

All three steps should be dropped for now. The staff account is the company's internal organization, the separate organization for employees' use of Claude, and it is about to be linked to the customer-traffic organization so that it can get Enterprise Frontier Safeguards (EFS, in beta) on Claude Platform. Until the link is in place:

- Don't open the Verification Portal (https://portal.anthropic.com) with the internal organization.
- Don't accept terms with it.
- Don't request zero data retention (ZDR) for it.

Any single one of these actions can block the link. Setup instead starts in the portal from the organization that carries customers' traffic.